Estimating costs from token counts alone, a developer of a mortgage-explainer chatbot misses a line item. The bot asks Claude to run a brief script that builds an amortization table. The script finishes within seconds, and the requests include no web tools.

On the Claude API, the code execution tool is billed by execution time whenever the request lacks `web_search_20260209`, `web_fetch_20260209` or a later version of either. That time is tracked apart from token usage, so a token-based estimate leaves it out. Execution time also has a 5-minute minimum, which means a script lasting a few seconds should be budgeted at 5 minutes, not at its real duration.

The estimate needs two parts: tokens, and execution time with the minimum applied. The time first draws on the organization's 1,550 free hours per month, after which the rate is $0.05 USD per hour, per container.